# Self-test: the Claude computer toolset in TypeScript

The questions concern the beta computer toolset in the Claude TypeScript SDK, where a driver is a subclass of `BetaAbstractComputerToolset20260801` that operates a desktop.

**1. A driver defines methods for five tools. What happens to the others?**
The computer use tool has 17 tools, so 12 remain. The SDK sends each of them to the API as disabled. The five implemented ones are on by default.

**2. A driver has no keyboard methods but overrides `execute`. Why does its constructor fail?**
Overriding `execute` counts as implementing `type`, `key`, and `hold_key`. Any of those three triggers a configuration error unless the caller passes a `confirm` callable, which approves or refuses calls, or switches the tools off with `configs`.

**3. Which types does that override use for its arguments?**
`name` is a `BetaComputerMemberName` and `input` is a `BetaComputerMemberInput`:

```typescript
import type {
  BetaComputerMemberInput,
  BetaComputerMemberName
} from "@anthropic-ai/sdk/resources/beta";
```

**4. A tool throws an exception whose message includes a local path. Does the SDK remove the path?**
No. Paths stay in a computer tool's error text and in the text it returns, and Claude reads both, truncated at 4,096 characters. Catch the exception in the tool and throw `ToolError` with your own message.

**5. Can the claude-quickstarts example be deployed as it is?**
It isn't production code. The `computer-toolset` example is a minimal driver, in TypeScript and Python, that controls a desktop over VNC, and it serves as a reference for writing your own. The recommended starting point is a partner's driver.